**A pairing conversation about shutting down TypeScript and Go sandboxes**

Two engineers are preparing per-session containers for Claude Managed Agents (beta). Each container runs the SDK's `EnvironmentWorker` on one claimed work item, with memory stores attached.

**Ines:** I was going to bind-mount the memory directories so that edits survive the container.

**Tomas:** You can skip that. The worker uploads changes before the sandbox exits, and a discarded sandbox leaves nothing to clean up. The image only needs `/mnt/memory` to be writable.

**Ines:** And when we stop a container early?

**Tomas:** Send a signal that the entrypoint converts into cancellation. A kill would prevent the upload. In TypeScript, both signals abort a controller:

```typescript
const controller = new AbortController();
process.once("SIGTERM", () => controller.abort());
process.once("SIGINT", () => controller.abort());
await new EnvironmentWorker({ client, workdir: "/workspace", signal: controller.signal }).handleItem();
```

**Ines:** Go has no `signal` option there.

**Tomas:** The context carries the cancellation instead:

```go
ctx, stop := signal.NotifyContext(ctx, os.Interrupt, syscall.SIGTERM)
defer stop()
environments.NewEnvironmentWorker(client, environments.EnvironmentWorkerOptions{Workdir: "/workspace"}).HandleItem(ctx, environments.HandleItemOptions{})
```

**Ines:** Where would sync tuning go later?

**Tomas:** Next to the working directory. There are two options, the sync interval and delete propagation. TypeScript takes `memorySyncIntervalMs`, in milliseconds, and `memorySyncDeletions` in the options object. Go takes `MemorySyncInterval`, a duration, and `MemorySyncDeletions` in `environments.EnvironmentWorkerOptions`.

**Ines:** The Python team will ask too.

**Tomas:** Their names are `memory_sync_interval`, in seconds, and `memory_sync_deletions`. They can pass them to the constructor or to the `client.beta.environments.work.worker()` factory.